**What is the ReportFindings tool call I see after a code review?**

*I just started with the TypeScript Agent SDK. After a review, there was a tool call named `ReportFindings` with a list in it. What's it for, and can I rely on the order? Once the list was even empty.*

`ReportFindings` reports code-review findings as a structured list in its `findings` array, which lets Claude Code render them instead of printing them as text. It requires Claude Code v2.1.196 or later.

The order has meaning: findings are sorted with the most severe first. One call holds at most 32 of them. An empty array is a valid result and means that no findings survived.